**Q: I'd like a research chatbot on Claude Managed Agents that starts in the browser but might move to Slack later. Is there a sample, and would I need a new handler?**

The Managed Agents: Chat SDK quickstart in the GitHub repository anthropics/claude-quickstarts fits, and the same handler carries over. It is a browser chat app powered by Claude Managed Agents and Vercel's Chat SDK, pairing a persistent Managed Agents session with each conversation. A research analyst researches with web search and streams its brief token by token while a live feed shows the tool calls. Swapping the Chat SDK adapter runs that handler on Slack, Teams, Discord, Telegram, or WhatsApp.